**Sampling parameters on Claude Opus 5.6**

Sampling parameters are request settings that influence how a model picks its output tokens. On a request to Claude Opus 5.6, they are among the settings that can return a 400 error. The place to check them is "Request requirements," a heading within the Claude Opus 5.6 migration guide, at https://platform.claude.com/docs/en/models/opus-5-6/migration-guide#request-requirements. That heading also addresses forced tool use and prefill, two other settings that can trigger the error on `claude-opus-5-6`.